**We haven't uploaded a floor plan yet. Will the daily production report break?**

No. In the claude-for-manufacturing plugin, the floor layout contract covers this case. The layout is normally stored as a `### Floor layout - <site>` section in the plant profile. When that whole section is absent, step 9a of the `daily-production-report` skill skips the floor view, which is the schematic that draws each machine's figures where the machine sits. In its place you get one line:

*"No floor layout is on file. Attach a floor plan (PDF or image) to set one up."*

Nothing else in the report changes, so the rest of it comes out as it otherwise would.